**`customUrl` for built-in web search**

`customUrl` holds the address of a search server that the organization runs itself, for the built-in web search in Claude Desktop on third-party (3P). It goes in the `websearch` entry of `managedMcpServers`, together with `"provider": "custom"`. The `headersHelper` executable outputs whatever header that search server expects, and the path shown is for macOS and Linux.

```json
{
  "managedMcpServers": [
    {
      "name": "Web search",
      "server": "websearch",
      "provider": "custom",
      "customUrl": "https://search.internal.example.com/v1/search",
      "headersHelper": "/opt/org/bin/search-headers",
      "toolPolicy": { "web_search": "allow" }
    }
  ]
}
```